**`gcloud` setup for MCP Registry HTTP authentication**

The `gcloud` CLI prepares a Google KMS key for HTTP authentication to the official MCP Registry (in preview). It logs in, sets the default project, creates a keyring in the `global` location, and creates an Ed25519 asymmetric signing key. The final command turns on Application Default Credentials (ADC), which lets the `mcp-publisher` tool sign with the key.

```bash
gcloud auth login
gcloud config set project "${MY_PROJECT}"
gcloud kms keyrings create "${MY_KEYRING}" --location global
gcloud kms keys create "${MY_KEY_NAME}" --default-algorithm=ec-sign-ed25519 --purpose=asymmetric-signing --keyring="${MY_KEYRING}" --location=global
gcloud auth application-default login
```